The internal cost portal of an online furniture retailer shows the "Catalog copy" project many times over. Every line has an identical project ID and an identical cost code, so the developer is about to add code that drops the repeats as duplicates.

Those lines are not duplicates. In the Usage and Cost Analytics API (beta, header `analytics-usage-cost-2026-08-24`), one project gets several rows with the same ID and tag value in two situations. The request might set `time_bucket_width` (`timeBucketWidth` in the Java and PHP SDKs, `TimeBucketWidth` in C# and Go), which gives each period a separate row. It might also group by a further dimension, which gives each combination a separate row.

Dropping rows would discard real periods or combinations. For one figure per project, the portal can add those rows together, or stop requesting the time buckets and the extra grouping.